**Q: What columns should go in a table comparing Claude models for a latency change? I have TTFT and tokens per second so far.**

Make the headline column seconds per completed task, measured on your eval, and put output tokens per task next to it.

Time to first token (TTFT) and output speed don't settle the question alone. A Claude model that does well on both can lose the gain by writing several times as many tokens or taking more calls, while a more capable model sometimes finishes in fewer turns. Seconds per completed task captures those effects, and the token column shows how much each candidate wrote. If a candidate is a larger model, also count what it adds per task against your cost limit.